To start a session for an agent that the Anthropic Terraform provider manages, pass the needed values out through Terraform outputs, because sessions aren't resources. The session can optionally name an agent version (`version`), vaults (`vault_ids`) and memory stores to mount (`resources`). It must always identify the agent and the environment, through the agent's `id` and the `environment_id`.